Amara's Python script for a legal-publishing newsletter leaves its event loop only when the reviewer approves the draft. She realizes that a run which uses up its revision attempts will never match that check.

Her session uses an Outcome in Claude Managed Agents (beta), where a grader agent scores the writer agent's work against a rubric. The Claude Cookbook's pattern collects every terminal verdict in a set and breaks on any of them:

```python
BETAS = ["managed-agents-2026-04-01"]
TERMINAL = {"satisfied", "max_iterations_reached", "failed", "interrupted"}
res = None

with client.beta.sessions.events.stream(session.id, betas=BETAS) as stream:
    for ev in stream:
        if ev.type == "span.outcome_evaluation_end":
            res = ev.result
            if res in TERMINAL:
                break

print(f"done: {res}")
```

Because `needs_revision` is absent from `TERMINAL`, the loop keeps streaming while the writer revises. After the break, `res` holds the final verdict, so Amara can check whether it equals `satisfied`.